Error code `cmek_key_disabled` appears on the Claude Messages API as part of a 400 error. It is returned for requests in a workspace that uses a customer-managed encryption key (CMEK), a key held in the customer's key management service, while that key is disabled. Re-enabling the key restores access to the protected data, but it doesn't trigger a retry of the requests that failed during the disabled period.